# Self-Test: Five Preserved Thinking Scenarios

Preserved thinking on the Claude API checks each replayed `thinking` block against the conversation before it. Decide what happens in each case, then read the answer.

**1.** This Python runs on a stored `tool_use` block:

```python
block["input"]["path"] = block["input"]["path"].lower()
run_tool(block["input"])
```

*Answer:* The history is mutated, giving `tool_use_rewritten` (kind `blocks_modified`). Normalize a copy and echo the original input as received:

```python
args = copy.deepcopy(block["input"])
args["path"] = args["path"].lower()
run_tool(args)
```

**2.** A brochure's signed URL is renewed between turns, and the file is unchanged.

*Answer:* Nothing breaks, because bytes are compared rather than URL strings. Different bytes or a changed block would report `image_url_resigned` / `media_content_changed`. Switching that earlier block away from its `url` source now would be an edit; a `file_id` or base64 has to be used from the first request.

**3.** A harness needs a reminder after tool results but does not have the beta for turn-scoped system messages (`clear_at: "next_user_message"`).

*Answer:* Add a text block after the `tool_result` blocks and leave it there. With the beta, append the turn-scoped system message and keep all earlier copies. On Claude Sonnet 5.5, neither form should follow every tool result.

**4.** A product must cap the images in user turns.

*Answer:* Strip deterministically to the cap minus headroom. Every time the cap is crossed, the history is edited, and that cost remains.

**5.** A thinking block is dropped, yet two successive requests show an empty diff, matching digests and no pattern.

*Answer:* This is not a bug in the harness. Report the request id to Anthropic.